Conversation history that a User builds up on a Claude Team or Enterprise plan can be reached by the organization behind the account. That organization may both access and export what its Users submit, with conversations being one kind of submitted data. The reason is its standing under Anthropic's Commercial Terms of Service, which make a commercial customer that creates a Claude for Work account the "Controller" of its Users' data.